A wedding photographer set her business numbers to arrive every Monday. She spends that morning editing and does not want the report held up waiting on a reply from her.

Under the report-pack skill in Anthropic's Small Business plugin, a scheduled run asks her nothing. Each one repeats Steps 1 through 3:

1. The `report-builder` skill runs the saved report pack.
2. The `business-pulse` skill adds a snapshot of the business for the same period.
3. The pack summary, the snapshot and the workbook are delivered as one message.

The instructions to Claude exclude questions, re-confirmation and any further cadence offer on these runs. The skill gives its reason directly: "A scheduled report that asks the owner anything has stopped being scheduled."